For a Team or Enterprise organization that wants Claude to browse without deploying an extension, one of the two browser options needs no installation at all. Claude works in a side panel of the desktop app, and the accounts available there are the ones that users sign in to in that panel or import. The requirement is that the Claude desktop app stays open and online. This option is Claude's built-in browser.